**I figured the parent channel entry under `sources` on Anthropic's Slack workspace resource would expose a field named something like `parent_channel_id`. Is that the name?**

No. In the Anthropic Terraform provider, the `slack_parent_channel` entry of the `anthropic_beta_claude_tag_slack_workspace` resource calls its only attribute `slack_channel_id`, the same name the `slack_channel` entry uses. Here it holds the parent channel's identifier, a read-only string that starts with `slch_`. You'll find this entry under `sources.guest_policy`, `sources.instructions` and `sources.model`:

```text
sources.guest_policy.slack_parent_channel.slack_channel_id
sources.instructions.slack_parent_channel.slack_channel_id
sources.model.slack_parent_channel.slack_channel_id
```

The enclosing `slack_parent_channel` name is what tells you the identifier belongs to the parent channel.